Changed memory files need uploading, and store directories need removing, before a self-hosted Claude Managed Agents worker (beta) exits in the middle of a work item. The sample Python webhook handler makes room for both by recording each running task with `inflight.add(task)` and dropping finished ones with `task.add_done_callback(inflight.discard)`. On the way down it cancels what remains in the `inflight` set and waits, in a function named `shutdown()`:

```python
for task in inflight:
    task.cancel()
await asyncio.gather(*inflight, return_exceptions=True)
```